A single-number promise for switching Claude models or lowering effort would claim more certainty than exists, since the effect on quality is unmeasured before the project's eval has run. The estimate is therefore written with a low end and a high end. To build it, a developer finds where the Claude API workload spends most heavily and applies the tradeoff curves that Anthropic publishes on its Cost Optimization page. That range is the effort/model ceiling on the cost shortlist.